To deploy Claude Gateway on Google Cloud with Agent Platform (formerly Vertex AI) as the upstream, there is a walkthrough at https://code.claude.com/docs/en/claude-apps-gateway-on-gcp. The whole of that walkthrough also exists as a script that works via `gcloud`, covering it end to end. The script is named `setup.sh`, and the anthropics/claude-code GitHub repository keeps it in `examples/gateway/gcp` among files meant as a working example for adaptation rather than a supported production deployment.